The developer of a museum's internal catalog-description assistant likes to learn by clicking through settings and fixing mistakes afterward. That habit is risky with Enterprise Frontier Safeguards (EFS), a beta feature, on Claude Models on Google Cloud (Anthropic managed), because some setup choices can't be undone.

Three decisions belong on paper before she touches the Claude Console. The first is which workspaces will use EFS, bearing in mind that it covers every request to every model in a workspace where it is on. The second is the cloud account and region for the Google Cloud Storage bucket. The third is the people: a cloud admin to run the setup file that creates the bucket and a key, an Organization Admin to connect the bucket and turn EFS on, and reviewers who will go through Safety Cases afterward.